A nonprofit produces lengthy annual impact reports with Claude and server tools. Its finance lead assumed one report meant one charge, yet the usage log shows several requests for a single report, and one tool appears to have run twice after a network error.

The reports use Resumable Messages (beta, header `resumption-2026-10-08`), where one assistant turn can span several requests linked by resumption tokens. The Claude API bills each request that it serves, and retries count. Each resuming request also counts the earlier output as input. A turn can pause many times, so the developer should set a budget for the whole turn and stop resuming when it is reached. The repeated tool run has an explanation too: when a resuming request fails and the code retries it, server tools can run again. Retry logic should be written with that possibility in mind.